**Glossary of `ant` CLI terms**

The entries below define vocabulary for `ant`, the command-line interface to the Claude API.

**`@completion`.** The `ant` command that emits a shell completion script. It supports bash, zsh, fish and PowerShell. In zsh, the script is saved as `_ant`, and the shell must then be restarted or have `compinit` run:

```bash
ant @completion zsh > "${fpath[1]}/_ant"
autoload -U compinit && compinit
```

**`@path` reference.** A way of filling a string field in a request from a file. `ant` inlines the file's contents into that field. It shares the `@` character with `@completion` but is a request feature and has nothing to do with shell setup.

**`ant auth login`.** The sign-in command. It starts a browser-based OAuth flow against the Claude Console and keeps the resulting credentials locally, where the CLI picks them up for API calls. Hosts without a browser are served by separate authentication options.

**Authentication alternatives.** Methods other than `ant auth login`. Among them are Workload Identity Federation, an API key, and Google Cloud credentials, the last being for Claude Models on Google Cloud (Anthropic managed).

**File input.** YAML or JSON files, both of which `ant` accepts as input.

**Typed flags.** Command-line options such as `--model` and `--max-tokens`, from which `ant` constructs a request body. They replace the hand-written JSON that a `curl` call would carry.

**YAML on stdin.** The other way of supplying a request body: YAML sent to the standard input of `ant`, which turns it into the request.